An IT administrator, Samuel, is writing guidance for colleagues who want Claude to help with browser work. Many of them stay logged in to a dozen web tools all day, and one asks him how much of that Claude could reach.

With Claude in Chrome, the feature through which Claude reads and acts on web pages, Claude sees what the user sees, just as it does with connectors. On the open web, though, that covers anything the user has access to. Samuel's guidance follows from this. Colleagues should be deliberate about what they give Claude access to on the web. For sensitive sites, they should narrow what Claude can act on and review each action before approving it. By default Claude in Chrome asks before sensitive actions, which gives them the chance to approve or deny each one.